**Do I have to turn on strict mode for Java tools?**

*I want strict tool use on my tools. With `BetaRunnableTool` in the Claude Java SDK, is that something I set myself?*

It is already on. For a `BetaRunnableTool`, the type that the beta tool runner executes, the SDK marks the tool with `strict: true` (strict tool use). It also works out three things from the input class you supply: the JSON schema, the parsing of Claude's input, and the tool name, which is the class name in snake case. This class yields a strict tool called `get_weather`:

```java
@JsonClassDescription("Get the current weather in a given location")
static class GetWeather {
    @JsonPropertyDescription("The city and state, e.g. San Francisco, CA")
    public String location;
}
```

Renaming the class therefore renames the tool.